The IT lead of an accounting software company wants developers to keep using Claude Code but without external tool servers for now. So far she has been asking people in chat to remove their servers by hand, and new ones keep appearing.

Claude Code has an enforced way to do it. She deploys `managed-mcp.json`, the administrator's system-level MCP file, with an empty server map:

```json
{
  "mcpServers": {}
}
```

This blocks every MCP server except the ones that load under exclusive control, such as in-process servers registered by the app that started the session, like the VS Code extension's own server. From then on, `claude mcp add` fails with `Cannot add MCP server: enterprise MCP configuration is active and has exclusive control over MCP servers`. Servers that users had previously configured in Claude Code stop loading by each user's next session.